For an escape-room design tool, a developer keeps counts of what Claude was producing when a reply paused. Her storage layer also copies everything from a response into the next request's history, and she wonders whether the leftover fragments belong there.

Resumable Messages (beta, header `resumption-2026-10-08`) puts those fragments in `incomplete_content`. Each item's type is `incomplete_` followed by the block's type:

- `incomplete_text`
- `incomplete_thinking`
- `incomplete_connector_text`
- `incomplete_tool_use`
- `incomplete_server_tool_use`
- `incomplete_mcp_tool_use`

New types can be added, so her counter needs an "other" bucket for unfamiliar values.

The items are for information only. Counting or displaying them is fine, and the code that resumes can ignore them completely. They must not be sent back in `messages`, so the storage layer has to exclude `incomplete_content` when it builds the history.